`RequestID` holds the request id of a Claude API call in the Claude C# SDK. It is found on the raw response, the HTTP response object that comes back when `WithRawResponse` is placed after the client. In the line below, `response` is the awaited result of `client.WithRawResponse.Messages.Create(...)`, and the id is written to the console.

```csharp
Console.WriteLine(response.RequestID);
```